The first guardrail of the iOS Join/Start Pattern, a Meeting SDK example in the Zoom plugin for Claude (anthropics/knowledge-work-plugins), states: "Do not put SDK secret in iOS app bundle." The pattern's two flows both get their signature from the backend. An attendee joining a meeting requests a short-lived signature there, and a host starting a meeting receives a role-aware signature from it.